A Claude Code agent that works across many sessions needs rules for handing work over, limiting its scope and showing results. Anthropic offers an example set of such rules: a progress-file handoff, one feature at a time, and proof before a test is marked passing. They are written down in a project file headed "Long-running conventions for this project", released under Apache-2.0 (Copyright 2026 Anthropic PBC). That file is `claude-code-config/.claude/CLAUDE.md` in the GitHub repository anthropics/cwc-long-running-agents.